`ZoomMtg.join()` enters a meeting in the Client View (full-page mode) of the Zoom Meeting SDK for Web. Three parameters are required: `signature`, the JWT signature from the backend; `meetingNumber`, given as a string or a number; and `userName`, a string. Of the optional parameters, `userEmail` becomes required for webinars, and `customerKey` is a custom identifier limited to 36 characters.

```javascript
ZoomMtg.join({
  signature: string,
  meetingNumber: string | number,
  userName: string,
  userEmail: string,    // Required for webinars
  customerKey: string,  // Custom identifier (max 36 chars)
});
```